**`config/`, `values.yaml` and Application values in a Claude Enterprise MCP tunnel**

`config/` is the directory that holds the files you edit for a Claude Enterprise MCP tunnel on Docker Compose. On Kubernetes the edits are values instead: `values.yaml` serves Helm and `kubectl apply` installs, and an Argo CD install keeps its values in the Application. Whichever place applies, the edit is then deployed to the running tunnel stack through a rollout that aims to interrupt as few calls as possible.